A developer at a podcast-hosting company notices that a secret starting with `sk-ant-api01-` was pasted into a public issue tracker. It is the Compliance Access Key for the company's event-export job, and he wants to know who used it.

The response is the same for a leaked Compliance Access Key or Admin API key. Delete it immediately, which takes effect on the next request. Then audit the Compliance API's Activity Feed using another key that has `read:compliance_activities`. Call `GET /v1/compliance/activities` with this filter:

```
activity_types[]=compliance_api_accessed
```

Narrowing to one key happens in the client. Keep only activities where `actor.type` equals `api_actor` and `actor.api_key_id` matches the compromised key. Because some Compliance API calls leave no activity, an empty result does not clear the key. Finally, rotate any downstream credentials that the leaked key could have reached.